**Choosing a vertical example in Claude for commerce**

Claude for commerce (GitHub repository `anthropics/commerce-agents`) is an open-source reference implementation meant for forking and adapting, with no supported product or hosted service behind it. It covers an in-app shopping agent for customers and a merchant agent for operations staff or platform sellers. Four vertical examples each supply a customer storefront and a merchant portal running on fictional data. Pick the one closest to what you sell.

**Retail** suits a general product catalog. The storefront uses the built-in components for search, comparison, plans, cart, checkout, and memory. The portal has a daily digest, staged restocks, and staged listing fixes. It also shows the analysis delegate, an optional helper for read-only queries, running over a SQL view.

**Travel** suits inventory tied to dates. Customers get date-bound inventory and an itinerary component. Merchants get an occupancy calendar and rate moves that apply to a date window.

**Telecom** suits plans sold to account holders. The storefront has account context, a plan matrix, and fee disclosures authored by the server. The portal reports plan mix, states which lines a price move affects, and protects regulated fees.

**Entertainment** suits ticketed events. Timed holds, waitlists, transfers, a venue map, and all-in fee disclosures make up the storefront. The portal tracks event pacing, offers hold releases that add real capacity, and preserves fees when prices move.

If fee handling is your main concern, compare telecom with entertainment, since both address fees in the storefront and in the portal.